**Could Claude in Chrome go ahead and buy something while running a task for me?**

It is built not to. Anthropic designed the Claude in Chrome extension to stop before taking sensitive actions, stating that "Purchases, financial actions, and other one-way doors wait for you." A one-way door here means a step that can't be walked back once taken. So when a task reaches a purchase or a financial action, the intended behavior is that Claude holds until you respond. Anthropic also cautions that its protections aren't foolproof, and it recommends reviewing Claude's prompts carefully and avoiding financial transactions with the extension.